**Citations too coarse? Look at how the blocks were cut**

A team puts an entire style guide chapter into a single text block and finds that Claude cannot cite anything smaller than the whole chapter. This follows from how the Claude API treats that kind of document: every supplied text block is exactly one chunk, and a citation cannot go below a chunk. Splitting the chapter into one block per guideline makes each guideline citable on its own.

```json
{
  "type": "content",
  "content": [
    { "type": "text", "text": "Spell out numbers below ten." },
    { "type": "text", "text": "Use sentence case in headings." }
  ]
}
```

This `source` shape defines a custom content document.